**Q: My understanding is that the Skills view in Claude Tag analytics is meant to help with cost decisions, not just curiosity about usage. Is that right?**

That matches how Anthropic describes it. In its October 26, 2026 changelog entry for the beta feature, Anthropic presents the Skills view as a way to see which skills attached in Slack channels "are earning their place in your spend" and to take off the ones that aren't. Anthropic's own summary is that "Use and spend now sit side by side." An admin can therefore look at how often Claude runs a skill next to the spending picture and decide whether the skill should stay attached.